**If the prompt never changes, how would Claude get any better on later passes of Ralph Loop?**

The improvement comes from Claude's own earlier output. According to its listing in the Claude plugin marketplace, the Ralph Loop plugin creates autonomous improvement cycles in which Claude reads its past work and uses it to inform the next attempt. The listing names two things Claude can refine its work against: test failures and previous attempts. This is why the loops are called self-referential. The prompt stays fixed, while file modifications and git history carry over between iterations, so each pass has the results of the earlier ones to examine. The listing describes this as a feedback loop for autonomous problem-solving.